`plugin_id` on a `plugin_installation_preference_updated` activity identifies the plugin that had the recorded `plugin_name` in the recorded marketplace (`marketplace_id`) when the org admin made the change. The activity comes from `GET /v1/compliance/activities` in Anthropic's Compliance API. The field may be null or absent in two cases: on activities recorded before the field was introduced, and when the plugin could not be found, for example because it had already been deleted.